`verification_portal_account_linked` is an activity type in Anthropic's Compliance API activity feed, returned by `GET /v1/compliance/activities`. It records that an account was linked to the organization in the Verification Portal. The activity's `account_id` string names the linked account and takes one of three forms: an AWS account ID, a Google Cloud project number, or a user profile ID such as "uprof_01HX...". In the response schema, the object is called `VerificationPortalAccountLinked`, and it also carries `account_type` and `actor`.